After moving a workspace from Enterprise Frontier Safeguards (in beta) to Legacy ZDR, a security team may see its requests get standard cyber safeguards and find the program's Claude Mythos models unavailable. This is what happens to any Legacy ZDR workspace, moved or not, whose organization has no data retention exemption covering the Cyber Verification Program. Such an exemption is Anthropic's authorization to use Claude Mythos or Claude Fable models under Legacy ZDR.